# Questions and answers: checking that a Claude Code plugin works before release

**How do I test the install that my users will go through?**
Build a local marketplace, meaning a JSON catalog on your machine that lists the Claude Code plugin. Add it from your shell, install the plugin from it, and open a session to see that it loads.

```bash
claude plugin marketplace add ./path-to-marketplace
claude plugin install <name>@<marketplace>
```

**A colleague offered to try the plugin. Do they need a marketplace?**
No. They can start Claude Code with the plugin loaded for that one session:

```bash
claude --plugin-dir ./deploy-helper
```

The path can point to a clone of your repository, to a folder they unzipped, or straight to the `.zip` file.

**Why does validation report one of my component paths?**
`claude plugin validate` reports any component path that doesn't begin with `./`. Add that prefix and validate again.

**How should a hook command name a file inside the plugin?**
Write the reference as `${CLAUDE_PLUGIN_ROOT}/...`. Use that same form inside MCP server configs.

**How do I find out whether a change broke behavior that used to work?**
If the plugin has an eval suite, run it from your shell:

```bash
claude plugin eval
```

Its purpose is to catch regressions when you change the plugin. A plugin without an eval suite skips this step.